Automated sync in a tool such as Argo CD must be turned off before you swap databases during a backup restore of self-hosted Claude Managed Agents on Kubernetes. The swap, which renames the restored database to the current database's name, requires stopping parts of the deployment. With sync on, the tool can undo your changes and restart what you stop. Keep it off until everything runs again and the tool's source matches what you deployed.